A user might say "fight everything" about risk appetite and later say "settle quickly," or give a threshold, name or date that shifts as the interview goes on. Some parts may have been left blank that the user would sooner fill in now than by re-running setup with `--redo`. Claude catches these by reading back through all answers in sequence, asking which conflicting answer governs, confirming final values and naming the gaps. This check happens before the plugin config is written, in the `/cold-start-interview` skill of Anthropic's claude-for-legal litigation-legal plugin.